`.addAllowedCaller(...)` is the call on a `Tool` that lists code execution as a permitted caller, which is how programmatic tool calling is set up in the Anthropic Java SDK. This non-beta Claude API feature also uses `CodeExecutionTool20260120` and `ContentBlockParam`.

```java
.addAllowedCaller(Tool.AllowedCaller.CODE_EXECUTION_20260120)
```

The request that follows reuses the container id found on the prior response:

```java
.container(response.container().get().id())
```